**Brokered Entra ID sign-in in Claude Desktop on 3P**

Brokered sign-in is a way for Claude Desktop on 3P to authenticate against Microsoft Entra ID. The app hands the sign-in to the operating system's native identity broker, which is the Microsoft sign-in component of Windows or macOS, instead of using a browser or a device code. Signing in this way lets Claude Desktop on 3P satisfy device-based Conditional Access policies. It is available on Windows and macOS, and not on Linux.